Whether a lesson comes with a student handout depends on whether students will hold a printed page. An oral lesson or K-2 phonics work may go without one, while a source-heavy lesson may need both the student materials and a source packet of its own. Cards, a sorting mat, a template or any other page the lesson calls for is included in the package. These rules on the document set come from the output contract of `k12-lesson-plan-creation`, the lesson-planning skill included with Claude for Teachers.